**Where do I look for the resumption token? I've enabled the beta and my long generations keep hitting the output cap.**

Look in the `message_delta` event of the Claude Messages API stream. With Resumable Messages (beta) enabled on the request, a stream that reaches `max_tokens` ends with a stop reason, and the same goes for one that reaches the server timeout. If `message_delta` has a resumption token, you can resume the stream.

Write the check as a condition and resume only when the token is present. The server timeout also needs a second branch in your code, because in some cases it ends in a `timeout_error` rather than a stop reason. Should a later request that carries the token fail mid-stream, send that request again with the same token.